**Approving changes to cloud scheduled tasks**

When Claude, running under the Claude Agent SDK, tries to create a cloud scheduled task, modify one or run one, listing the tool in `allowed_tools` (Python) or `allowedTools` (TypeScript) doesn't pre-approve the action. The app's `canUseTool` callback allows or denies every such call it receives. Two routes can approve the call ahead of the callback: `bypassPermissions` mode does so, and auto mode's classifier may. The tool that makes these calls is `RemoteTrigger`.